Server-managed settings are a way to deliver Claude Code managed policy from the claude.ai admin console. Because the policy comes from the console, it stays outside the code repository. For dev containers, this is the alternative to copying `managed-settings.json` to `/etc/claude-code/managed-settings.json` in a Dockerfile, a step that anyone with write access to the repository is able to change or delete.